**What a default launch review covers, from first to last**

Reviewing a product launch for legal risk can start with promises already made to customers and end with the use of AI. Between those two points come data handling, attack surface, intellectual property, outside vendors, regulated sectors and advertising. That sequence is formalized in Anthropic's anthropics/claude-for-legal repository: contractual commitments is first, privacy second, security third, IP fourth, third-party interactions fifth, regulatory / sector-specific sixth, marketing claims seventh and AI governance eighth. Together they make up the product-legal plugin's Eight-Category Launch Review Framework.